Tom handles sales operations for a software company and wants two lists from Zoom Events after a product launch: the people who signed up, and the people who attended a given session. He assumes a single permission returns both.

They are two endpoints with two different permissions. The partner-built Zoom plugin in Anthropic's knowledge-work-plugins repository includes a reference of granular OAuth scopes, which pairs each Zoom API endpoint with the permission it uses. Its Zoom Events Registrants group has exactly two entries. "List registrants" uses `zoom_events:read:list_registrants`, and "List session attendees" uses `zoom_events:read:list_session_attendees`. Both are read scopes, and both are also listed with an `:admin` suffix:

```
zoom_events:read:list_registrants:admin
zoom_events:read:list_session_attendees:admin
```

An integration that fetches both of Tom's lists needs one scope for each.